**Q: What are "skills" in Claude, and do I need a paid plan to get them?**

No paid plan is needed. Skills extend what Claude can do by giving it access to specialized knowledge and workflows, and they are available on the Free, Pro, Max, Ultra, Team, and Enterprise plans. The requirement to watch is code execution: the feature only works when code execution is enabled for your account or organization.

Skills also reach beyond the Claude apps. You can use them in Claude Code, and they are available in beta to all API users who use the code execution tool.